Decades of industrial data create a complex context, and an engineer searching through it risks drowning in documentation. To get relevant, accurate information to engineers instead, the global software company IFS relies on Claude's Skills to manage that context. Anthropic reports this use in its customer story about IFS Nexus Black, the builder of the Claude-based assistant Resolve.